Claude Code managed settings and plugins are the two ways an administrator can deliver a hook to every user of Claude Desktop on 3P. A hook runs at set points in a session, and with either delivery method it runs in tasks, chats, and local Code sessions. Managed settings suit a hook that users must not be able to turn off or change. A user's `disableAllHooks` setting doesn't stop hooks that arrive through managed settings.